A travel-planning assistant on Claude Fable 5.2 summarizes older turns in its own code and keeps the latest ones word for word. The developer suspects this costs the model some earlier reasoning, but wants the cost measured before changing anything.

Arm 2 of the preserved-thinking three-arm protocol measures it. Preserved thinking is the Claude API check that ties each `thinking` block to the conversation that came before it; edits to that history invalidate the block. For Arm 2, the developer leaves the harness (the request-building code) unchanged and sets `drop_block` in the eval runner's configuration, so invalidated reasoning is dropped and the request does not fail. The runner records `input_transformations`, which holds entries for dropped blocks, for every response. The developer then joins those records to each conversation's eval score and token usage, using the same frozen inputs as the other two arms.